After a contractor leaves and is taken out of a Claude Platform organization, one of their API keys may fail while another continues to work. The key that keeps going is a workspace key, which isn't disabled by its owner's removal. The key that fails is the Claude Code key, the per-user key minted when the contractor signed in to Claude Code. Removal from the Claude Code workspace alone, without leaving the organization, would have stopped that key too.